A library's agent is assigned to merge duplicate records across twelve branch catalogs. One run ends after seven branches with "Want me to continue with the rest?" In another run, staff watch dozens of tool calls go by with hardly a sentence of explanation.

Both patterns are known behaviors of Claude Fable 5.2. On long, multistep tasks it sometimes ends a turn before the work is done: it lists what remains, offers to continue, or stops at an ordinary obstacle. This happens more often at `low` and `medium` effort, so the developer should check which effort level the agent uses. The API default is `high`.

Claude Fable 5.2 can also make long runs of tool calls with little user-facing text, and may make its first call without announcing it. The prompt should cover finishing the whole task and keeping staff informed.